When a prospect says a rival is cheaper, a seller can explain what the price difference gets the buyer. If the prospect says the rival does the same thing too, the reply describes how your approach differs. Should the prospect report hearing good things about the rival, the seller first acknowledges the rival's strength and then states where the two companies differ. These three pairings form the objection-handling table on the one-page sales battlecard in the competitive-brief skill of Anthropic's marketing plugin.